When a role on a resource is granted to or revoked from an email invitee or an account outside the organization, the Claude Compliance API feed shows that person's email address. Entries about members or groups carry no address, and the value is missing or null there. The field in question is `target_email`, found on the `role_assignment_granted` and `role_assignment_revoked` activities that `GET /v1/compliance/activities` returns.